**Q: We're a GitLab shop. Can Claude pull our organization's plugins from GitLab, and does that mean Claude Code cloud sessions work with our GitLab repos too?**

Yes to the first, not yet to the second. On Claude Team and Enterprise plans, an organization plugin marketplace, the collection of plugins that owners distribute to members, can sync from a repository hosted on gitlab.com or on a self-managed GitLab instance. That GitLab support is in beta, and it covers plugin marketplace sync only. Claude Code cloud sessions don't support GitLab repositories yet, so connecting GitLab for your marketplace doesn't make those repositories available to cloud sessions. As with any organization marketplace, Cowork and Skills must both be enabled for your organization first.